`allowManagedMcpServersOnly`, combined with an empty `allowedMcpServers`, blocks the MCP (Model Context Protocol) servers that plugins provide in Cowork (local mode) tasks in Claude Desktop. The key doesn't apply to connectors or to Cowork's built-in tools. Both names are Claude Code managed settings, which Cowork tasks read from the computer's `managed-settings.json` file or device management policy, except when the Claude Desktop policy sets `requireCoworkFullVmSandbox` to `true`.